A homebrewing recipe assistant shortens Claude's older replies before storing them, then rebuilds each conversation from the shortened copies. On Claude Fable 5.1, longer chats now fail with this message:

```text
The block is bound to a different conversation
```

The error comes from preserved thinking, which determines whether Claude can use a thinking block (its reasoning from an earlier turn) that the app sends back. On models with preserved thinking, including Claude Fable 5.1, a block is tied to the `system` prompt, the `tools` and the messages that came before it. A trimmed reply is a changed message, so the blocks after it no longer match what preceded them.

The developer should store assistant turns whole and send them back exactly as the Claude API returned them. It also pays to check for code that alters `system` or `tools` between requests, since those changes break the same tie.